Two things have to outlast any summary in a graded search benchmark: the question that was asked and the instruction on how to format the answer. When the Claude Messages API compacts a conversation on the server, meaning it swaps the history for a summary, the built-in summarization prompt has no knowledge of this, because it was deliberately written without any particular task in mind. The way to supply that knowledge is a custom `instructions` string on the `compact_20260112` edit, used under the `compact-2026-01-12` beta.